The Claude Pro plan includes Claude Cowork, the capability that lets Claude complete multi-step tasks in files and tools the user chooses. Pro costs $17 per month with the annual subscription discount, billed as $200 up front, or $20 when billed monthly. Anthropic describes it as suited to quick tasks like organizing a folder or pulling together a short report. Because Cowork consumes limits faster than Chat, Anthropic suggests that heavy users consider upgrading. Usage limits apply, tax is not included, and Anthropic can change prices and plans at its discretion.